The output rule of Resumable Messages has two halves. This beta Claude API feature continues a paused turn with a resuming request, and across those requests no output counts toward `output_tokens` twice. The same text can still be charged again in a different role: whatever earlier output the model sees on a resuming request is billed as input for that request.